**Q: Which credential types can a Claude Managed Agents vault hold for authenticating to an MCP server?**

A vault, where third-party credentials are registered for sessions to use, has two categories keyed by `mcp_server_url`.

The first is `static_bearer`, which holds a fixed `token`.

The second is `mcp_oauth`, which holds an `access_token`, an `expires_at` value and an optional `refresh` block that Anthropic uses to refresh the token automatically. The `token_endpoint_auth.type` field for the refresh takes one of three values: `none`, `client_secret_basic` or `client_secret_post`.

In both categories the secret values are write-only and are never returned.